**Local MCP servers in Claude plugins**

A local MCP server is a plugin component that runs on the user's computer with the same permissions as any other program the user runs. Claude plugins may include such servers, which run in Claude Cowork and Claude Code but not in chat. Because of those permissions, plugins should be installed only from trusted sources. On an Enterprise plan, an admin may have restricted which plugins can be installed or disabled local MCP servers entirely.